A developer building a research agent on `claude-opus-5-6` might plan for a less expensive model to condense its history, and might expect a summary every time the token trigger is hit. Neither assumption holds. The summary comes from whichever model the request names, here Claude Opus 5.6, with no alternative selectable. And because the agent sends `tools`, a summary can occasionally be missing when a tool gets called in its place. These are the two current limitations of threshold compaction, the beta automatic summarizing feature of the Claude Messages API.